Dana, a QA lead, signed off on a question-answering feature because every generated query ran without an error. A week later, a manager noticed that one of the totals was wrong. The Claude Cookbook guide "Text to SQL with Claude" (September 23, 2024) warns about this: evaluating a Text to SQL system, one that converts natural-language questions into SQL, isn't always straightforward.

A query can be written correctly and still give the wrong answer. It can also work without being the best way to get the result. Difficulty varies too, since some queries are simple to generate and others are very complex.

Dana's "did it run?" test covers only syntax. The guide's approach is an evaluation framework built with Promptfoo, an open source LLM evaluation toolkit, whose tests vary in difficulty and also check whether the SQL captures the question's intent and whether its results match expected outcomes.